A comment, commit, piece of code, wiki edit, issue or other contribution that doesn't align with the community's rules can be removed, edited or rejected. Doing so is both a right and a responsibility of the community leaders, who explain their moderation decisions when appropriate. The same people clarify and enforce the standards and answer inappropriate, threatening, offensive or harmful behavior with corrective action that is appropriate and fair. These duties are set out under "Enforcement Responsibilities" in the Code of Conduct of the GitHub repository anthropics/claude-tag-plugins.